The send gate note that the `/oc-status` skill attaches to each draft opens with the words "This is a draft status email for attorney review before sending to outside counsel." It then names four things for the reviewer to check: privileged content not intended to be shared outside the engagement circle, factual accuracy, tone, and budget posture. The skill is part of the litigation-legal plugin in Anthropic's claude-for-legal GitHub repository and drafts weekly status requests to outside law firms.